A task that needs only a few tool calls gets slower and more expensive if it is handed to another agent, and Claude Opus 5 is quicker to make that handoff than earlier models were. Where the harness supports such helpers, tell Claude Opus 5 to finish small work itself, never to use helpers to verify its own output, and to prefer one over several when one is enough. Reserve them for sizeable, independent tracks that can run in parallel. Deterministic caps on launches are the alternative. Both methods control subagent delegation.